Kenji maintains the build for a telehealth startup's desktop client. After he adds Zoom's C++ library, the compiler complains about missing types inside files he did not write.

The zoom-meeting-sdk-windows skill, part of the partner-built Zoom plugin in Anthropic's knowledge-work-plugins repository, attributes errors like these to dependency bugs in the headers of the Zoom Meeting SDK for Windows. It reports three. The SDK headers lack `#include <cstdint>`. The file `meeting_participants_ctrl_interface.h` doesn't include `meeting_audio_interface.h`. And `rawdata_renderer_interface.h` only forward-declares `YUVRawDataI420`, meaning it names the type without defining it.

Kenji can compare his compiler output against those three cases and then open the skill's Build Errors Guide, `troubleshooting/build-errors.md`, which provides the missing `<cstdint>` fix, the missing `AudioType` fix and the missing `YUVRawDataI420` fix. The skill's documents are based on SDK v6.7.2.26830.